The Ravio MCP is the Claude marketplace integration through which Claude reaches Ravio's compensation benchmarks, together with a user's own pay and salary bands. Its tool list includes two lookup tools, both starting with `find`:

```
find_benchmarking_locations
find_job_positions
```

One name refers to benchmarking locations and the other to job positions. The listing shows them by name only, with no parameters given.